**Q: I inherited a pipeline built on Claude's Message Batches API. Sometimes it can't submit, and sometimes it can't fetch results. Where would you look?**

For trouble with the requests themselves, confirm three things. The total batch size must not exceed 256 MB, and an oversized request might return a 413 `request_too_large` error. Every request must use a supported model. Each request's `custom_id`, the label that ties a result to its request, must be unique within the batch.

For missing results, check two more. Fewer than 29 days must have passed since the batch's `created_at` time (not `ended_at`), because downloads stop after that. Also confirm that nobody canceled the batch.